A new operations analyst at a nonprofit is mapping how the staff's Claude add-ons are organized. Before looking at individual items, he wants to see the collections that hold them, including any that employees keep for themselves.

Those collections are plugin marketplaces, the places where Plugins live. The Claude API's List Plugin Marketplaces endpoint returns them:

```
GET /v1/organizations/plugin_marketplaces
```

The response covers the organization's own marketplaces as well as its members' personal ones, so a single endpoint gives him both categories for his map. The order is newest first. This call belongs to the beta Organization endpoints, and its path uses `plugin_marketplaces`, separate from the `/v1/organizations/plugins` path that lists the Plugins themselves.